A single-call tool-use loop is code that reads only the first `tool_use` block in a Messages API response and sends back one result. A `tool_use` block is Claude's request to run a tool. Such a loop breaks when Claude's response holds several tool calls. With three calls in the response, one gets its result, the other two never get theirs, and the Messages API rejects the request. The loop has to collect every `tool_use` block instead.